**Two audits, one pile of worker updates**

An auto-parts catalog written in C# lets an agent audit brake listings and filter listings at once. Worker status updates arrive mixed together, and the developer wants a separate panel for each audit.

Each audit is a workflow run in Claude Managed Agents (beta), the execution of an agent-written program whose agents work in their own session threads. Membership is established when a thread is created: a run's threads are those whose `session.thread_created` event had the run's `workflow_run_id`.

The developer keeps a dictionary from thread to run, filled from each `session.thread_created` event by reading `WorkflowRunID`, the C# name of that field. Every thread status event names its thread in `session_thread_id`, which C# and Go call `SessionThreadID`, Java calls `sessionThreadId` and PHP calls `sessionThreadID`. Looking that value up in the dictionary tells the app which panel to update.